To check from a shell which members an organization-owned Plugin is for, a Claude Enterprise administrator needs the Plugin's ID and an accepted key, such as an Admin API key with the `read:plugins` scope. The key travels in the `Authorization` header after the word `Bearer`, next to a version header:

```bash
curl https://api.anthropic.com/v1/organizations/plugins/$PLUGIN_ID/installation_settings \
    -H 'anthropic-version: 2026-10-21' \
    -H "Authorization: Bearer $ANTHROPIC_API_KEY"
```

This request calls the Plugins API's List Plugin Installation Settings endpoint.